**I generate JSON with a script and pipe it into `ant`. That's standard Unix practice, so it should be fine, right?**

Not with `ant`, the Claude Platform CLI. When another command produces the request body, don't pipe it. If the document arrives too late, the CLI can send the request without it, and it gives no warning that this happened.

Write the generated JSON or YAML to a file first, then redirect that file to standard input. For example, once your script has saved `body.json`, create an agent (a beta resource) like this:

```bash
ant beta:agents create < body.json
```

Because the file is already complete when `ant` starts, the request doesn't depend on how quickly your script finishes.